Dashes in the metric columns of the Eval table, in the claude-api skill's full eval report viewer, indicate that scores arrived in the wrong shape. Each declared metric column is supposed to hold a number. The remedy lies in the eval runner: it has to write scores keyed by metric id with numeric values, so that its `grade` output is a `{metric_id: number}` dict, and the report is then rebuilt.